The bracketed labels after each citation look cluttered to a legal secretary formatting a draft brief, and she wonders whether they can be removed or merged before the supervising attorney reads it.

The draft came from the brief-section-drafter skill in the litigation-legal plugin of Anthropic's claude-for-legal repository, and that skill says never to strip or collapse these tags. Each one records where a citation came from, such as `[Westlaw]` or `[model knowledge — verify]`. According to the skill, citations tagged `verify` carry higher fabrication risk than citations retrieved by a research tool and should be checked first. The tags are the reviewing attorney's fastest signal about which citations to Shepardize first, meaning check for good-law status and later history, before the brief is filed. Removing them would take that ordering away from the attorney.